**Worked example: a shop on Zoho Books and Shopify**

An owner uses Anthropic's Small Business plugin with Zoho Books and Shopify connected, and no email connector. The plugin's connector map determines which finance skills can take their connected path.

Zoho Books is a ledger, which is what `month-end-prep`, `invoice-chase` and `tax-season-organizer` each require. It also satisfies `cash-flow-snapshot`, which accepts a ledger or a payments connector. `ap-processor` needs a ledger plus Mail (Gmail or Microsoft 365), so here it uses its fallback: PDF or photo bill uploads, with entries exported.

Had nothing been connected, `month-end-prep` would take statement or CSV uploads, `invoice-chase` would turn an accounts receivable CSV into drafted reminders, and `cash-flow-snapshot` would take a CSV. `tax-season-organizer` would take CSV or document uploads, and its tax math is US-only.

Data gaps remain on the connected path. The map says Zoho Books holds invoices, estimates, sales orders, expenses, purchase orders, customer payments, bank and cash account balances, contacts with a 1099 flag and the organisation record. It has no bill object, bank-transaction feed, journals or report endpoints for P&L, cash flow or aging. A skill that needs an aging report asks for the export and says so. For comparison, the map lists NetSuite as a full ledger via reports and SuiteQL, and QuickBooks as a full ledger with documented report traps.

Shopify supplies orders, customers, products with images, stock levels and ShopifyQL analytics, with one `productId` per inventory read. Its scopes exclude Shopify Payments, so it has no payouts. The owner is asked about settlement timing, which is never inferred.